A trip-planning agent built on Claude Opus 4.7 consults a second model for guidance on tricky itineraries, and a debug panel prints the guidance as text. The developer is moving the main model to Claude Opus 5.6 and wonders whether the consulting setup can stay as it is.

This setup is the advisor tool, which is in beta, and it needs two checks. First, Messages API requests to `claude-opus-5-6` must use a supported advisor. The API rejects Sonnet models, Haiku models, and Opus models before Claude Opus 5, so an advisor from any of those groups has to be replaced to avoid a 400 error.

Second, every supported advisor returns its advice encrypted. Code coming from Claude Opus 4.8, Claude Opus 4.7, Claude Opus 4.6, or Claude Sonnet 5 that reads the advice text must be updated, and that includes this debug panel.